**`Array.isArray` as the guard for `BetaMessageParam` blocks (Claude API, TypeScript SDK v1)**

`Array.isArray(message.content)` is the test to run before iterating over the blocks of a `BetaMessageParam` in `@anthropic-ai/sdk` v1. It is false both for string content and for `undefined` content, which a beta system message can have, so one check covers the two cases with no blocks:

```typescript
const types = Array.isArray(message.content) ? message.content.map((block) => block.type) : [];
```

For type annotations, note that `BetaMessageParam["content"]` includes `undefined`. The content of a user or assistant message is described by `BetaMessageContentParam`.